In-Client OAuth is, in the view of the zoom-apps-sdk skill from the partner-built Zoom plugin in Anthropic's knowledge-work-plugins repository, the best user experience for authorizing a Zoom App, since it needs no browser redirect. The app gets a `codeChallenge` and `state` from its backend, calls `zoomSdk.authorize()`, listens for `onAuthorized`, and posts the returned `code` and `state` to the backend for token exchange.

```javascript
const { codeChallenge, state } = await fetch('/api/auth/challenge').then(r => r.json());

await zoomSdk.authorize({ codeChallenge, state });

zoomSdk.addEventListener('onAuthorized', async (event) => {
  const { code, state } = event;
  await fetch('/api/auth/token', {
    method: 'POST',
    body: JSON.stringify({ code, state })
  });
});
```